**Q: My understanding is that when Qualified Health's AI flags a patient, a clinician still reviews the case and can check where each finding came from. Do I have that right?**

Yes. As Anthropic's case study describes it, Qualified Health's Claude-powered platform surfaces patients who meet its guideline-based criteria directly in clinicians' existing workflows for review. It also generates supporting documentation that traces each finding back to source data, the underlying patient records. The case study says this approach shortens the path from identification to treatment while preserving clinician oversight. Qualified Health founder Justin Norden said that no fully automated clinical decisions are being made and that clinicians review every output.